Copied from an old internal snippet, a dog-grooming booking assistant sends the word `default` as its workspace whenever it trades an identity provider's JWT for a Claude API token. It works, and the developer asks whether to keep it, replace it or delete it.

In a Workload Identity Federation (WIF) exchange, the literal `default` means the organization's Default Workspace. It is accepted but deprecated, both in the request field `workspace_id` and in the SDK variable `ANTHROPIC_WORKSPACE_ID`. The replacement is that workspace's tagged ID:

```bash
export ANTHROPIC_WORKSPACE_ID="wrkspc_..."
```

Deleting the value is the other option when the federation rule has just one enabled workspace, since the server scopes the token to that sole workspace when `workspace_id` is omitted. A rule enabled for all workspaces or for more than one requires the value, so in that case the assistant must send the `wrkspc_...` ID.